A developer who wants Claude to reason through a problem and then return parseable JSON does not have to choose between the two. Thinking, meaning Claude's reasoning ahead of its final answer, stays unconstrained by the schema, and tool calls and tool results are also outside its reach. Only what Claude outputs directly must conform. That is how the response schema works in structured outputs on the Claude API, where it is set with `output_config.format`.